**Cold calls terrify me. Is there anything in the claude-for-legal Law Student Plugin that simulates being questioned by a professor?**

Two skills in Anthropic's Law Student Plugin address this. `/law-student:cold-call-prep [case]` takes a case, predicts the questions a professor might ask about it in a cold call, and drills you on them. `/law-student:socratic-drill [subject]` works at the subject level: it asks a question, you answer, and it pushes back. The Socratic drill does not give you the answer. Both belong to the plugin's learning-mode skills, which are deliberately built to withhold answers so that you learn by doing the reasoning yourself.